NVIDIA OpenShell is open source, and its license is Apache 2.0. Anthropic stated this in the Claude changelog entry of Sep 28, 2026, which announced that OpenShell can serve as the runtime for self-hosted sandboxes in Claude Managed Agents. That support was described as a public beta, with OpenShell controlling what an agent can access and do.